Non-technical employees debugging network issues or analyzing data, research teams building frontend visualizations, and security teams reading unfamiliar code all follow one pattern: AI strengthens a person's core expertise and lets them reach into neighboring domains. Anthropic argues that this undercuts the belief that only professional engineers with specialized tools, working in an IDE, can do serious development or solve problems with code. Its 2026 Agentic Coding Trends Report presents the observation under the heading "Everyone becomes more full-stack."